**Q: I thought I had to sit and watch the tab the whole time or Claude would stop. Can I go do something else during a long Claude in Chrome task?**

You can. Claude in Chrome handles complex, multi-step workflows in the background and carries on after you switch tabs. The condition is that Chrome remains open.

Turn on notifications so that you know when to come back. Claude then alerts you when it needs your permission for something or when it has finished a task, which lets you concentrate on other work in the meantime.